# Choosing a credential for Claude Platform on AWS: SigV4 or a short-term API key

Claude Platform on AWS is the Anthropic-operated Claude API reached through an AWS account. It accepts AWS Signature Version 4 (SigV4) request signing or an API key. An API key is either a long-lived key from the AWS Console or a short-term key, which is a time-limited token generated from AWS credentials. Three questions settle the choice.

**Does the process that calls the API hold AWS credentials?** If it does, SigV4 is usually the simpler option. Any process able to produce a short-term key on its own already has what SigV4 needs.

**Is the caller a different process from the credential holder?** Short-term keys exist for this case. Typical recipients are an LLM gateway, a serverless function, or a tool that can send bearer tokens but cannot sign with SigV4. The short-term key replaces a long-lived key provisioned in the AWS Console.

**Which language will generate the token?** AWS publishes three generator libraries on GitHub:

- JavaScript: `aws/token-generator-for-aws-external-anthropic-js`
- Python: `aws/token-generator-for-aws-external-anthropic-python`
- Java: `aws/token-generator-for-aws-external-anthropic-java`

All three pick up AWS credentials through the standard provider chain. The token they return goes out as `Authorization: Bearer <token>`.

Choosing short-term keys adds one IAM requirement. The principal whose credentials generate the token needs everything a SigV4 principal needs, including `aws-external-anthropic:CreateInference` on the workspace, `sts:GetWebIdentityToken` and `sts:TagGetWebIdentityToken`. It also needs `aws-external-anthropic:CallWithBearerToken`, the action that permits API key authentication.